A changelog entry for the Claude Agent SDK for Python should keep to the format already used in CHANGELOG.md, with sections like New Features, Bug Fixes, Documentation, Internal/Other changes and, if there are any, Breaking Changes. Which ones appear depends on what actually changed: "Include only the sections that are relevant based on the actual changes. Write clear, user-focused descriptions." Claude receives these instructions from `generate-changelog`, a custom command in the GitHub repository anthropics/claude-agent-sdk-python.